In one week a site director hears of two problems: a nurse performed a visit procedure differently from the protocol, and a clerk typed a wrong lab value into the database. He wants to know whether these are the same kind of problem and who should fix each. Section 10.1.8 of the NIH/FDA clinical trial protocol template in Anthropic's clinical-trial-protocol skill treats them separately. Correcting procedures that are not in compliance with the protocol is its example of a quality assurance (QA) issue. Correcting errors in data entry is its example of a quality control (QC) issue. The template says each site's standard operating procedures (SOPs) for quality management should describe who will be responsible for addressing QA issues and QC issues, so his site's SOPs are where he should find the answer.